**Q: I launched Claude Code with `--add-dir ../tools` and said yes to the prompt. The plugins switched on in that folder's settings still aren't there. Didn't my "yes" cover it?**

No. Answering the prompt that `--add-dir` shows doesn't save trust for the added directory. Claude Code v2.1.319 or later runs a trust check, and until trust is saved it skips part of that directory's plugin settings:

- `extraKnownMarketplaces` entries, which declare plugin marketplaces, are skipped.
- `enabledPlugins` entries set to `true`, which turn plugins on, are also skipped in an interactive terminal session.

To save trust, start a Claude Code session in `../tools` itself and accept the workspace trust dialog there.